**Every Claude model has an off switch for thinking, right?** *I'm writing a fallback that sends `{"type": "disabled"}` whenever latency spikes.*

No, and that fallback would fail on eleven models. The Messages API returns a 400 error for `thinking` type `"disabled"` on Claude Fable 5.2, Mythos 5.2, Opus 5.6, Sonnet 5.6, Opus 5.5, Sonnet 5.5, Fable 5.1, Mythos 5.1, Fable 5, Mythos 5, and Mythos Preview.

All eleven use adaptive thinking by default, where Claude determines whether and how much to think. To cut latency on them, lower `output_config.effort`, which scales down the whole response, thinking included. Claude Sonnet 5.5 alone has another option: `{"type": "between_tools"}` turns off up-front thinking at `low`, `medium`, or `high` effort, and returns a 400 error at `xhigh` or `max`.